One HTTP 503 response from the Claude API's Workspaces endpoints must not be answered by repeating the create call, because the Workspace already exists. In this case creation went through, while part of what was requested either failed to take effect or may have failed to. The caller follows the instructions in the error's `message` and finds the ID of the newly created Workspace under `workspace_id` in `WorkspaceCreatedIncompleteErrorDetails`. The code identifying this partial result is `workspace_created_incomplete`.